**Two writers, one memory document: Terraform and the agent**

Conflicts arise when both a Terraform configuration and a running agent control the text of the same memory document. Claude Managed Agents change documents while sessions run, and a configuration that declares the document's content can replace those changes with the declared text. Decide which documents the agents own. In the Anthropic Terraform provider, each of those is an `anthropic_beta_memory` resource, and the fix is to add `lifecycle { ignore_changes = [content] }` to it.